"Tool Calls Failing" is the troubleshooting entry that the plugin-dev toolkit's mcp-integration guide (tool-usage.md in anthropics/claude-plugins-official) provides for Claude Code plugins whose calls to Model Context Protocol (MCP) tools do not succeed. It lists four checks. Authentication must be valid. The parameters must match the tool's schema. All required parameters must be provided. The debug logs should also be read, and they come from running Claude Code this way:

```bash
claude --debug
```